# Self-test: automated handling of spend limit increase requests

These questions concern the Spend Limits API, which is available to Claude Enterprise organizations and not to Claude Platform (Claude Console) organizations. An increase request is what a member files to ask for a higher spend limit.

**1. What three things does a scheduled review job do on each run?**

It fetches the pending requests, evaluates them against the organization's approval policy, and resolves each by approving or denying it.

**2. Write the Python SDK call that retrieves the queue.**

```python
import anthropic

client = anthropic.Anthropic()

increase_requests = client.beta.organization.spend_limits.increase_requests.list(
    status=["pending"], limit=100
)

for increase_request in increase_requests:
    print(f"{increase_request.id}: {increase_request.status}")
```

The Enterprise Admin API key needs `read:spend_limits` for this call.

**3. A colleague proposes looking up each requester's current cap in a second call. Is that necessary?**

No. A pending request already names the requester in `actor.user_id` and carries a live `spend_summary` containing their current effective `amount` and their `period_to_date_spend`. That is sufficient for a decision.

**4. Give an example of a policy that leaves some decisions to people.**

Approve automatically when the member's current `amount` falls below a threshold, and route members with larger caps to manual review.

**5. The IT portal already emails members when a request is decided. What should the job send?**

It should pass `suppress_notification: true` (`suppress_notification=True` in Python) when resolving the request, whether it approves or denies, because the organization's own system handles the notice. Both actions require `write:spend_limits`.